`CS1024: Preprocessor directive expected` is what the build prints for a veterinary clinic's appointment-reminder tool. Its developer wanted the Claude-calling file to declare its own dependency, script style, so she began `Program.cs` with these two lines:

```csharp
#!/usr/bin/env dotnet
#:package Anthropic@*
```

Both lines are .NET file-based-app syntax, and either one fails with CS1024 when the file is compiled through an existing `.csproj`, as hers is. The fix is to delete them. Inside a project, a `Program.cs` that uses Anthropic's C# SDK is a plain body: `using` statements first, then top-level statements, which sit directly in the file outside any class.

```csharp
using System;
using Anthropic;
using Anthropic.Models.Messages;

AnthropicClient client = new();
```

The dependency she wanted to declare belongs to the project, and `dotnet add package Anthropic` puts the package reference there.